**Reference card: portability and data handling of `output_config.effort`**

**What it does.** Effort sets how many tokens Claude spends across text, tool calls and thinking. This Python SDK request to the Claude API asks Claude Sonnet 5.5 for low effort:

```python
import anthropic

client = anthropic.Anthropic()

response = client.messages.create(
    model="claude-sonnet-5-5",
    max_tokens=4096,
    messages=[{"role": "user", "content": "Suggest a title for a post about sourdough"}],
    output_config={"effort": "low"},
)
```

**Most portable API.** The Messages API supports effort on each of the cloud platforms. Managed Agents, which sets `effort` on the agent's model object or in a session's model override, reaches fewer of them. It has no effort listing on Amazon Bedrock (bedrock-runtime), Claude Models on Google Cloud (Google managed), Microsoft Foundry (hosted on Anthropic) or Microsoft Foundry (hosted on Azure).

**Most portable models.** Six models have Messages API effort everywhere: Claude Opus 5.5, Claude Opus 5, Claude Opus 4.8, Claude Sonnet 5.5, Claude Sonnet 5 and Claude Haiku 5.5. "Everywhere" here means Amazon Bedrock, Amazon Bedrock (bedrock-runtime), Claude Platform on AWS, the Anthropic managed and Google managed offerings of Claude Models on Google Cloud, and Microsoft Foundry whether hosted on Anthropic or on Azure.

**Data handling.** The endpoint concerned is `/v1/messages` when the request uses `effort`.

| Program | Status |
| --- | --- |
| Zero data retention (ZDR) | Eligible, with restrictions on Covered Models |
| HIPAA | Eligible |

The two rows differ in one respect. The ZDR status carries the Covered Models qualifier, while the HIPAA status is stated simply as eligible.